Chiamaka manages Claude Code for a consultancy through server-managed settings. She wants every session to report which policy values it ended up with, but she has put it off, fearing that hundreds of consultants would be interrupted by an approval prompt.

That prompt won't appear for this change. Server-managed settings can set `OTEL_LOG_MANAGED_SETTINGS` to `1` without showing the security approval dialog. The reason is the variable's narrow effect: it only adds the organization's own redacted policy to an event the organization already receives.

That event is `claude_code.managed_settings_resolved`, an OpenTelemetry event in Claude Code v2.1.274 or later that logs the managed settings a session resolved. With the variable on, it gains the redacted `managed_settings.settings` attribute and the `managed_settings.resolved_sha256` digest, which Chiamaka can read in her configured telemetry backend.